**A dependable splitting method for production RAG**

A production RAG (Retrieval Augmented Generation) application on the Claude API benefits from a way of splitting documents that is simple, handles every document type and doesn't break the pipeline. Teams can accept pieces that are consistently reasonable even when they fall short of perfect. The method often chosen for these reasons cuts text to a fixed length and repeats some characters between neighboring pieces. Its name is size-based chunking with overlap.